**Build logs as a system message: harmless shortcut?**

*My tool runs a build and returns a long log. It's context, not something the user typed, so `role: "system"` feels like the natural home in the Claude Messages API. Right?*

Keep it out of there. Claude treats whatever appears in a mid-conversation system message as instructions from you, the operator, and follows it. Raw tool output placed there receives operator-level authority, so a log line that reads like a command would carry the weight of your own instructions.

Return the log in a `tool_result` block, the block that carries a tool's output back to Claude. The same applies to retrieved documents, web content and any other text from outside the conversation. Using `tool_result` doesn't finish the job: continue applying jailbreak and prompt-injection mitigations.